**Troubleshooting entry: a 400 error about modified thinking blocks**

**Symptom.** An application that uses tools with the Claude API continues a conversation after a tool call, and the request fails with HTTP 400. The error type is `invalid_request_error`, and the message contains this text:

```
`thinking` or `redacted_thinking` blocks in the latest assistant message cannot be modified
```

**Cause.** The assistant message that requested the tool included thinking blocks, meaning content blocks of type `thinking` or `redacted_thinking`. Somewhere between receiving that message and sending it back, the application changed those blocks.

**Fix.** Return the whole assistant message exactly as it arrived. After it, append the `tool_result`, the block that carries the tool's output to Claude.

**Check the appended result too.** While repairing this step of the loop, look at what goes inside the `tool_result`. It should hold the tool's data and nothing more. Claude's training leads it to regard instructions found in tool results as third-party content that may be untrusted, which is the pattern of a prompt injection. A developer who tucks a directive into the result can therefore fix the 400 error and then meet a different problem, where Claude declines to act on the result or asks the user for confirmation.

Directives from the developer have a better home: a `user` turn that follows the `tool_result` block. The repaired sequence is then:

1. The assistant message, unaltered, with its thinking blocks intact.
2. The `tool_result`, limited to data.
3. Any developer instructions, in a `user` turn after that block.